Oluwaseun keeps a spreadsheet of every workspace his publishing company has opened and closed in its Claude organization. He has been typing names, tags and dates by hand after each closure, and he would like to capture them from the API instead.

When he calls Archive Workspace in the Claude API's beta organization API (`POST /v1/organizations/workspaces/{workspace_id}/archive`), the reply is a `BetaWorkspace` object describing the workspace. The example response contains twelve top-level fields: `id`, `archived_at`, `compartment_id`, `created_at`, `data_residency`, `display_color`, `external_key_id`, `name`, `tags`, `type`, `user_profile_id` and `inference_data_privacy`.

For his sheet, `name`, `created_at` and `archived_at` fill the main columns. In the example, `tags` is an object of key-value pairs such as `"env": "prod"` and `"team": "platform"`, while `data_residency` and `inference_data_privacy` are nested objects as well.